Before attaching a saved Claude API conversation to a bug report, a QA engineer named Tomasz reads every message. Between the turns he finds encrypted chunks and assumes that whatever he can't read holds nothing of note.

Those chunks are thinking blocks, the records of reasoning that Claude produces before its final answer. They can contain private information, and because they are encrypted, inspecting the transcript doesn't reveal it. Reading the visible messages tells Tomasz nothing about what the blocks hold.

An account check addresses this on Claude Mythos 5.2, Claude Fable 5.2, Claude Sonnet 5.5, and Claude Haiku 5.5. On those models, only the creating account or a linked account can read a thinking block, which helps keep a shared transcript from exposing the reasoning inside it.